Every mod Aisha installed in Claude Code went silent, though she changed no code and no settings. She has been rereading her configuration for an hour.

The cause may lie outside her machine. A Claude Code message with the words `the rollout switch served off` means Anthropic has turned installed mods off remotely. She can meet it in two places, with slightly different lead-ins.

Running `claude plugin test` in the shell, from a directory that holds no mod, prints a message including:

```text
hooks modules are turned off in this process: the rollout switch served off
```

In the debug log, the refusal follows `hooks module`, the mod's name and `not loaded:`, and starts with:

```text
hooks modules are turned off for installed plugins in this process: the rollout switch served off
```

A similar message, `the rollout switch was saved off by an earlier session`, instead points to a saved value that may be out of date.